Moving money, placing orders and running a strategy with real capital are three actions that Claude cannot take through its plugin for building and backtesting Hyperliquid perpetual futures strategies. A user who wants a strategy started or stopped does that personally, in a web app. The plugin is Keel, the app is the Keel web app, and these limits are stated in Keel's listing in the Claude marketplace.